**Status codes from a Claude Desktop bootstrap server**

The status code from a bootstrap server, the organization-hosted endpoint that supplies each user's configuration, decides what Claude Desktop does next. `200` makes the app parse the response and apply it. `304` makes it re-serve the response it has cached. A `3xx`, or any non-2xx status other than those and `401`/`403` (which concern sign-in), is a fetch error. After a fetch error the app uses the last good response from the current session if it has one; without one, it stays in the degraded sign-in state.